A telemetry destination's workspace list in the Claude API can be edited in two ways. A caller can add or remove one workspace at a time, or replace the whole list with an update to the destination, which is an OpenTelemetry destination registered for the organization. The list holds at most 1,000 workspaces. The requests below add one workspace, remove one workspace, and update the destination, in that order:

```
POST /v1/organizations/telemetry_destinations/{destination_id}/workspaces/{workspace_id}
DELETE /v1/organizations/telemetry_destinations/{destination_id}/workspaces/{workspace_id}
POST /v1/organizations/telemetry_destinations/{destination_id}
```